**My Python Agent SDK app authenticates fine on new sessions, but resuming from our session store gives `Not logged in`. We use `apiKeyHelper`. What's going on?**

Check which settings file holds the helper. When the Python Claude Agent SDK resumes from a `SessionStore`, it runs the Claude Code subprocess with `CLAUDE_CONFIG_DIR` pointing at a temporary config directory, and it copies only credentials and `.claude.json` into it. Your user `settings.json` stays behind, so an `apiKeyHelper` defined there isn't available and the run fails with `Not logged in`.

Move the `apiKeyHelper` to managed or project settings. It still works from those, because Claude Code reads those files from locations that `CLAUDE_CONFIG_DIR` doesn't affect. The TypeScript SDK has copied the user `settings.json` since v0.3.222, so that setup works there.